**Our authorization codes are fresh. Why would a slow user still fail?**

*I mint the code at the moment of redirect, so I figured it doesn't matter how long someone spends signing up through our Claude connector.*

It matters, because the limit applies to Claude's request, not to your code. Claude's request is the authorization request that Claude sends your server when someone adds the connector. If more than 30 minutes pass between saving it and redirecting, Claude refuses the redirect.

Record the current time when you save the request, and check it before the final redirect. Past 30 minutes, skip the redirect and ask the person to connect again from Claude. Short sign-up steps help people stay inside the window. Signing in with Claude is in beta, so this behavior can change.